To get an eval report from a script that already runs a Claude application over test inputs, the script only has to produce output in the shape the report expects. Nothing else about it needs to match, because the report depends on a single contract: `results.jsonl` plus `traces/`, following the report schema. In the `/claude-api build-eval` workflow, this is handled by keeping the script instead of swapping in the scaffold, and by writing a thin adapter around it.